To find out which hosts to test before the Claude Desktop older-servers security change, a Claude for Government administrator needs the list of allowed hosts. One view may not give the whole picture, since organizations and directory groups can each have different entries. The path in the admin portal starts at **Settings**, continues through **Config** and **Sessions and access**, and ends at the setting named **Allowed network hosts**.